**Sending Wolfram Alpha's output back to Claude**

*My code ran the Wolfram query that Claude asked for. Can I just send the output as a fresh message?*

The Claude Cookbook's Python recipe (April 3, 2024) sends it together with the earlier turns, in a second call with three messages:

```python
response = client.messages.create(
    model=MODEL_NAME,
    max_tokens=2000,
    tools=tools,
    messages=[
        {"role": "user", "content": prompt},
        {"role": "assistant", "content": message.content},
        {
            "role": "user",
            "content": [
                {
                    "type": "tool_result",
                    "tool_use_id": tool_use.id,
                    "content": str(tool_result),
                }
            ],
        },
    ],
)
```

First comes the original prompt, then Claude's first reply (`message.content`) as the assistant turn, then a user turn holding a `tool_result` block. Its `tool_use_id` is the `id` of Claude's `tool_use` block, and the result is converted with `str()`. The same `tools` list goes in again, with `max_tokens=2000`.